`unrestricted` mode, when a Claude Managed Agents (beta) cloud environment truly needs it, comes with precautions. The mode lets sandbox code send requests to any internet host that is not on a general safety blocklist, and anything in the sandbox can leave it. Secrets and sensitive files therefore stay out of the sandbox, and the agent receives only the credentials that its task needs. Two further measures are worth considering: changing the `bash` tool's permission policy from the default `always_allow` to `always_ask` or `auto`, and watching the session's events.